A smart-home assistant controls so many devices that one tool exists just to point Claude at the right commands. The developer wants that finder to reply early with "still searching", and later to add an explanatory sentence next to its pointers.

Neither works on the Messages API. The pointers are `tool_reference` blocks, and a call that returns them accepts one result only. Text, an image or a document beside them gives the 400 error `cannot be mixed with other content`. In a running result (`status: "running"`) or a late result (one that follows an earlier result of the same call), the error is ``a `tool_result` that holds a `tool_reference` block``, even when that block is alone. The safe design lets the finder finish and then sends one final result containing only the `tool_reference` blocks. Claude can get the explanation from a later tool call.